**Do I really have to send Claude the schema for every tool up front? Our internal platform exposes CRM, billing, ticketing and calendar actions, and a request like "reschedule my call" touches maybe one of them.**

No. The Claude API has a feature for this case called tool search. It fits agents that have a large catalog of tools, of which only a few matter for any one request, and where you don't want all the schemas (the tool definitions) in context from the start.

With tool search, Claude searches the tool set and loads only the schemas relevant to the task. For your rescheduling request, that means the calendar definitions get loaded while the billing and ticketing ones can stay out of context.